**`billing_error` in Claude Managed Agents sessions**

`billing_error` is one of the values of `error.type` on a `session.error` event in the Claude API's beta Managed Agents sessions. It reports that the caller's organization or workspace cannot make model requests, either because credits have run out or because a spend limit has been reached. Sending the same work again with the same credentials will not succeed. The caller has to resolve the billing state first. These events are returned by the List Events endpoint, which can filter to errors:

```
GET /v1/sessions/{session_id}/events?types[]=session.error
```